**`ApiKey` in version 13 of the C# `Anthropic` package**

`ApiKey` on `AnthropicClient` and on `ClientOptions` holds the Claude API key, and C# SDK v13 (API version `2026-10-21`) sends it as `Authorization: Bearer`. A key in `ANTHROPIC_API_KEY` follows the same path. For AWS, the `Anthropic.Aws` release that depends on v13 does this with `ApiKey` in `AwsClientOptions` and with `ANTHROPIC_AWS_API_KEY`. `AnthropicFoundryApiKeyCredentials` keeps sending `x-api-key`, while `ApiKey` in `MantleAwsClientOptions` was a bearer token already.